Memory import, the Claude feature that brings in memories from other AI providers, is available on six plans: Free, Pro, Max, Ultra, Team, and Enterprise. It runs on the web and in Claude Desktop. One exception applies: Enterprise organizations that use the legacy memory experience, the older version of Claude's memory from chats, can't currently import memories. The feature is experimental, and Claude may not always successfully incorporate what is imported.